**One successful retry doesn't fix the conversation**

A developer catches a 400 error from Claude Opus 5.6, retries once with the invalid thinking dropped, and gets a response. The next turn sends the same stored history without the setting and fails again. The edited message is still there, so the thinking blocks after it still fail the Claude API's prefix check, which compares `system`, `tools`, and earlier messages with what preceded each block. The retry changed nothing beyond itself, because the beta setting `thinking.block_binding.prefix_mismatch_behavior` (header `thinking-binding-controls-2026-08-01`) acts on a single request at a time.